**Q: I've used Spring AI's ChatClient plenty. How does the Java MCP example attach the tools and keep chat history?**

Both are set as defaults on the builder. The Brave Search chatbot, a Model Context Protocol (MCP) client, builds its `ChatClient` this way:

```java
var chatClient = chatClientBuilder
    .defaultSystem("You are useful assistant, expert in AI and Java.")
    .defaultTools(SyncMcpToolCallbackProvider.builder().mcpClients(mcpSyncClients).build())
    .defaultAdvisors(MessageChatMemoryAdvisor.builder(MessageWindowChatMemory.builder().build()).build())
    .build();
```

`defaultSystem` sets the system text. `defaultTools` receives a `SyncMcpToolCallbackProvider` built from `mcpSyncClients`, which brings the MCP tools into the chat. `defaultAdvisors` receives a `MessageChatMemoryAdvisor` built around `MessageWindowChatMemory`. That last class maintains the conversation memory, so the chatbot remembers context from previous messages.